**There's no output to report when Claude's bash tool asks for a restart, so I assume I swap the shell silently and send nothing back. Correct?**

No, a reply is still expected. When Claude sends the bash tool input `{"restart": true}` over the Claude API, your application has three steps to carry out:

1. Kill the shell process that is currently running.
2. Start a new shell process.
3. Return a `tool_result` that confirms the restart.

Your application owns the bash session, so the restart happens only when your code performs it. The confirmation completes the round trip for that tool call, after which Claude either requests another command or answers with text. The new session begins clean, without the old shell's state.